Up to 15 minutes may pass before access returns after you repair an IP allowlist (beta) from a blocked network. The repair is open to an admin or owner, which in Claude Enterprise means an owner or primary owner, provided the "from any IP address" checkbox is selected. On the settings page, either turn the allowlist off or add your current address with **Add it**, then click **Save** and confirm. Reach that page directly (Security in the Claude Console, Organization and access in claude.ai) or by clicking **Open IP allowlist** in the Console or Claude in a browser.